**Q: New to Cowork. Where do I get one of Anthropic's plugins, and is there a wait before I can use it?**

Open Customize → Plugins in Claude Cowork to see the plugins in the Anthropic marketplace. A plugin is a packaged set of skills built around a job, such as finance or sales work. Installing takes three steps:

1. Browse until you find the plugin that matches your work.
2. Click **Install**.
3. Approve the connectors the plugin uses.

There's no wait after that, because the plugin's skills are available immediately. You can use the plugin as-is or shape it to your team afterward.